A workflow that deploys a city-council meeting summarizer handles everything inside its workspace without trouble. The developer now wants it to create a second workspace too, and asks what decides the reach of the identity it runs as.

On the Claude API, a service account is nothing more than an identity. Its abilities come from its workspace memberships and the federation rules that target it. A token receives only what is allowed by both the rule's `oauth_scope` and the account's `organization_role`. That role is an optional argument in the Anthropic Terraform provider and defaults to `developer`.

This workflow's rule has the `workspace:developer` scope, so it manages resources within the workspace but not organization resources such as workspaces, service accounts, federation issuers, and federation rules. An organization admin can create the workspace at a terminal after `ant auth login --profile admin --scope org:admin`.